**A cluster networking choice that can break the gateway**

Rewriting pods' addresses inside a Kubernetes cluster conflicts with the egress gateway of self-hosted Claude Managed Agents. The typical symptom is uniform: each request from a sandbox comes back with `503`. The gateway relies on pod addresses to tell sandboxes apart, so it needs to see them exactly as they are. An operator who meets this symptom should look for anything in the cluster's network that alters those addresses. One known example is a kube-proxy option, `--masquerade-all`.